**A repeating timer in a Claude Code mod**

Sam runs timed team stand-ups and wants to type `/countdown 60` in Claude Code and be told when time is up. A mod, plugin code whose hooks handle events, can do it. `$.clock.every(1000, callback)` repeats each second and returns a timer, and `timer.cancel()` stops it. This JavaScript goes in `countdown/hooks/register.js`:

```javascript
export function register(on) {
  on('command.run', { command: 'countdown' }, async ($, e) => {
    let left = Number(e.args)
    const timer = $.clock.every(1000, () => {
      left -= 1
      if (left === 0) {
        timer.cancel()
        $.ui.toast('Time is up')
      }
    })
    return {}
  })
}
```

`e.args` holds the text typed after `/countdown`. At zero, the callback cancels the timer and shows a toast. Returning `{}` prints nothing in the transcript. This file contains only the hook and does not register the command itself.